**Our Claude prompt labels ticket intent nicely now. Is that everything a routing system has to account for?**

Intent, meaning what the customer is asking for, is only one input. Routing and prioritization might also be influenced by factors such as urgency, customer type, SLAs (service level agreements) or the language of the ticket. Two tickets can share the same intent, say a software bug, and still be prioritized differently if one is more urgent or falls under a different SLA. When you build an automated routing system on the Claude API, consider these other criteria alongside intent and work out which of them affect where your tickets go and how they are prioritized.